**Q: My Python call to Claude's Excel Skill finished without an exception. Can my script just print "done", or is there something to check first?**

Check the download results first. The Claude Cookbook notebook "Claude Skills for financial applications" (October 15, 2025) reports success only when two things hold: the results list is not empty, and its first entry has `"success"` set.

```python
from file_utils import print_download_summary

print_download_summary(excel_results)
if len(excel_results) > 0 and excel_results[0]["success"]:
    print("\nāœ… Financial dashboard Excel created successfully!")
```

Here `excel_results` is the second value returned by the notebook's `create_skills_message` helper, which sends the beta Skills request to `claude-sonnet-5-5` and downloads the generated files. `print_download_summary` comes from the cookbook's `file_utils` module rather than from the Anthropic SDK.